# Three Gmail Traps in Anthropic's Small Business Plugin

Anthropic's Small Business plugin, published in the GitHub repository anthropics/knowledge-work-plugins, gives Claude a set of skills for finance, sales, marketing, operations and hiring. Its shared file `small-business/shared/gmail-inbox-traps.md` describes three ways a mail-reading skill can go wrong: a label query by ID that returns nothing, an inbox made up mostly of machine mail, and the reproduction of authentication codes. The harm is either a report that is confidently wrong or a leak of something that should have stayed private.

The label trap shows how a wrong report arises. According to the guide, the Gmail connector's own documentation says that label search takes label IDs instead of display names, and it points to `list_labels` for fetching them. A skill that follows this instruction gets an empty list back, with no error and no warning. The result cannot be told apart from a label that is really empty, so the skill concludes that there are no leads and says so.

The authentication trap shows how a leak arises. Digests, morning briefs and triage summaries quote subjects and snippets, so any of them could carry a code into a chat transcript, a saved file or a Slack channel that other people can read, where it invites an account takeover. The guide's rule is that authentication material never leaves the inbox. It covers one-time passwords, verification and security codes, password-reset links, magic sign-in links, API keys and tokens, and multi-factor prompts.

That rule tightens with distance. The guide calls a code in chat bad and a code in a Slack post or saved document worse, because such output outlives the conversation and reaches people who were never part of it. Outward writes therefore get the strictest reading.